**I'm handling errors from attaching buckets in the Claude API. When I get `storage_not_attachable`, how do I tell which setting was the problem and why?**

Look in two places. The error is an HTTP 400 from the Claude API's beta External Storage feature, which covers buckets in your organization's own cloud account, and it means this storage can't be attached to a particular setting. That setting is named in `field`, a string in the details object `BetaStorageNotAttachableErrorDetails` that identifies the request field at fault. The reason for the refusal is given in the error's `message`.